Client-side fallback is narrowest on Microsoft Foundry (hosted on Azure). There, the Claude SDK middleware that retries refused requests on your listed models is in beta on the Messages API for five models, fewer than on any other platform: Claude Opus 5.5, Claude Opus 5, Claude Sonnet 5.6, Claude Sonnet 5.5, and Claude Haiku 5.5. No Fable or Mythos model is on that list.